Self-hosting in Claude Managed Agents (beta) comes in two scopes.

- **Self-hosted sandboxes** provide self-hosted execution: the sandbox where the agent runs sits on infrastructure you control, for compliance or data-residency requirements.
- **Self-hosted Claude Managed Agents** provides a self-hosted service: the whole Managed Agents service runs on your own infrastructure.

The first concerns where execution takes place, and the second concerns the entire service.